Making Claude specific to one financial services firm involves three needs, each met by a building block in Anthropic's financial industry guide. Access to the firm's data comes from connectors. Repeatable completion of particular tasks is taught through skills. When a specific job calls for an installable package that combines skills, subagents and connectors, the building block that provides it is a plugin.